Twelve microservices, twelve repositories: a hotel-booking platform's engineer assumes that means twelve reviewer agents, since each must know which code to read.

One agent is enough. In Claude Managed Agents the repository is specified on the session, the individual run, and not on the reusable agent. The Python SDK's `client.beta.sessions.create` accepts a `resources` list with a `github_repository` entry next to `agent`, `environment_id`, `async_tools` and `title`:

```python
import os

session = client.beta.sessions.create(
    agent={"type": "agent", "id": agent.id, "version": agent.version},
    environment_id=environment.id,
    async_tools={"type": "enabled"},
    title="Code review session",
    resources=[{
        "type": "github_repository",
        "url": "https://github.com/owner/repo",
        "mount_path": "/workspace/repo",
        "authorization_token": os.environ["GITHUB_TOKEN"],
        "checkout": {"type": "branch", "name": "main"},
    }],
)
```

The agent must already exist before this call. To review another service, the engineer starts a new session with the same stored agent ID and a different `url`.